Devraj leads IT at a logistics company. He has three questions about the packaged instructions his staff give Claude: whether he can oversee them for the whole company, whether outside vendors have built any, and whether the format is tied to a single platform.

Anthropic covered all three points in an update to its Agent Skills announcement dated December 18, 2025. Agent Skills are folders of instructions, scripts, and resources that Claude loads when needed. The update reported that Anthropic had added organization-wide management for skills, which answers his first question. It had also added a directory featuring partner-built skills, where Devraj can look before his team builds something new. Finally, Anthropic published Agent Skills as an open standard for cross-platform portability.